When a Claude Enterprise admin oversees spend limits for many groups, a script can take over the repetitive parts of that work. It can fetch the effective limit and month-to-date spend for every member, flag people close to their cap, spot fast-changing usage, handle increase-request reviews, and apply or remove an override for a single user. The interface for this automation is the Admin API. Changing a group, seat-type or org-level limit, or a pooled group budget, remains a job done in Organization settings.